**Starting background watches without asking Claude**

Some background watches in Claude Code can begin on their own, so you don't have to ask Claude to start them. The way to get this is to have a plugin declare the watch, which then starts automatically when that plugin is active. Such watches are called plugin monitors, and they are an alternative to requesting a watch from Claude through the Monitor tool.